An engineering lead keeps pushing back on research findings. Whenever the team's researcher reports a recurring problem, he asks how many people raised it, what they said, and why it matters for the product.

The theme format of `/research-synthesis` answers each of those questions. This skill, part of the Design plugin in Anthropic's anthropics/knowledge-work-plugins repository, uses an output template that gives every key theme four parts:

```markdown
#### Theme 1: [Name]
**Prevalence:** [X of Y participants]
**Summary:** [What this theme is about]
**Supporting Evidence:**
- "[Quote]" — P[X]
- "[Quote]" — P[X]
**Implication:** [What this means for the product]
```

Prevalence tells the lead how many participants out of the total are behind the theme. Summary describes it. Supporting Evidence holds direct quotes, each attributed to a participant by number in the form P[X]. Implication states what the theme means for the product.